**Q: I keep bombing Evidence questions. Am I right that the claude-for-legal study plan will shift more time to Evidence once it sees that?**

Yes, provided the low scores are consistent. The study-plan skill in the claude-for-legal law-student plugin tells Claude to adapt the plan the next time you run `/law-student:study-plan --update`, or when any skill detects that the plan is stale. At that point, a subject with consistently low scores is promoted in two fields of `study-plan.yaml`: `priority` and `weekly_hours`. The adjustment also works below the subject level. Weak subtopics recorded in `session_history`, the plan's log of completed sessions, are flagged for the next scheduled session on that subject. If your Evidence entries list `hearsay-exceptions`, for example, that subtopic is flagged for your next Evidence session.